A running async call on the Claude Messages API, that is, a custom tool call answered with `status: "running"` whose final result hasn't been sent yet, doesn't freeze the conversation. Claude may call the application's other tools in the meantime, and the application answers those calls as it normally would. Claude can also tell the user what is happening, and it can respond to the next message that the user sends.